The sponsorship requirement in SEP-2149 applies to every Model Context Protocol (MCP) Working Group and Interest Group. It states that a group and its leadership must be sponsored by at least two Core Maintainers or by one Lead Maintainer. Core Maintainer and Lead Maintainer are org-wide roles defined by the MCP Contributor Ladder. SEP-2149 is the Specification Enhancement Proposal on group governance created on 2025-01-15, and its Final status means it documents the accepted design without reflecting later changes.